**Q: Do I have to give up automatic tool execution to get live output from Claude? Right now I let the SDK run my tools, and I only see text once everything is done.**

No, you can have both. The Claude SDK tool runner (beta) is the helper that runs your tools when Claude calls them and manages the request/response cycle. It has a streaming mode in which each turn's response is processed incrementally. Every iteration of the runner gives you a stream object, and iterating that object gives you events. In Python it looks like this, where `calculate_sum` is a tool defined with `@beta_tool`:

```python
client = anthropic.Anthropic()
runner = client.beta.messages.tool_runner(
    model="claude-opus-5-6",
    max_tokens=1024,
    tools=[calculate_sum],
    messages=[{"role": "user", "content": "What is 15 + 27?"}],
    stream=True,
)

for message_stream in runner:
    for event in message_stream:
        print("event:", event)
```

Check your language first. The PHP tool runner doesn't currently stream, and the Rust SDK has no tool runner.